# Design note: where credentials go during Claude Code gateway model discovery

When `CLAUDE_CODE_ENABLE_GATEWAY_MODEL_DISCOVERY=1` is set, Claude Code sends an authenticated request to the `/v1/models` endpoint of an Anthropic Messages-format gateway at startup to fill the `/model` picker. Gateway operators need to know which headers carry the credential and where the request can travel.

**Headers.** From v2.1.248, Claude Code sends two credential headers and leaves out either one whose value doesn't resolve.

| Header | Usual value | With company sign-in |
| :- | :- | :- |
| `Authorization` | `ANTHROPIC_AUTH_TOKEN` as a bearer token, or else the `apiKeyHelper` value as a bearer token | The sign-in's token |
| `x-api-key` | The API key Claude Code resolved, such as `ANTHROPIC_API_KEY` | Omitted |

If the `apiKeyHelper` value is the only credential a developer has, the gateway receives that value twice, once in each header.

Older clients send a single header. Before v2.1.248, a set `ANTHROPIC_AUTH_TOKEN` results in `Authorization` alone, and every other case results in `x-api-key` alone. A gateway with a mix of client versions will therefore see requests with one header and requests with two.

**Destination.** Claude Code treats every redirect response as a failed discovery, so that the credential can't leak to wherever the redirect points. No exception exists for `http` to `https`, and the developer sees no error. The endpoint has to be served at the configured base URL itself.

Because the gateway is the sole destination, disabling nonessential traffic in Claude Code leaves the discovery request in place.